**Want Claude Tag to check something every 15 minutes. Possible?**

No. A scheduled job in Claude Tag can run at most once an hour, and Claude declines a schedule that runs more often than that. Every 15 minutes is over the limit, and so is every half hour.

Ask for an hourly schedule or a slower one instead. This message stays within the limit, provided the channel has a monitoring connection such as Datadog or PagerDuty:

```text
@Claude every two hours, check the alerting dashboard against its last state. For anything new, post when it started, what changed around then, and what to look at first.
```

Daily and weekly schedules, such as a weekday standup summary or a Friday digest, are also comfortably inside the hourly cap.